**`coworkTabEnabled` and `modelCatalogEnabled` set to `false` (Claude Desktop)**

`coworkTabEnabled` and `modelCatalogEnabled` each changed their `false` behavior in Claude Desktop v2.37337.1 (2026-10-13). With `coworkTabEnabled` set to `false`, Cowork tasks stayed listed in the sidebar and opened read-only instead of disappearing. With `modelCatalogEnabled` set to `false`, picker names, descriptions and effort options came from the catalog bundled with the app.